**The order of work when prospecting**

In her first month at a private equity firm, an associate emailed a founder whom a partner had turned down a year earlier. She now wants a fixed sequence that puts the background check ahead of the email.

The `deal-sourcing` skill in Anthropic's private-equity plugin, part of the anthropics/financial-services repository on GitHub, follows a 3-step sourcing pipeline:

1. **Discover Companies.** Claude researches potential targets against the user's criteria and produces a shortlist.
2. **CRM Check.** Before outreach, Claude checks whether the company or founder already exists in the firm's CRM, its record of relationships.
3. **Draft Founder Outreach.** Claude drafts personalized cold emails to founders or CEOs.

Because Step 2 comes before Step 3, existing relationships and prior passes are flagged ahead of the writing. The skill also tells Claude to present the shortlist for the user's review before drafting emails.